# How to add GitHub repository files to a Cowork project

A Cowork project is a set of local folders, standing instructions, links and memory that Claude starts each session with. A project can also hold files from a GitHub repository, but only where three conditions hold: your organization deploys Claude Desktop with its own model provider, it has set up the GitHub connector, and it has not turned on the project coordinator. With the project coordinator on, projects offer neither **GitHub** nor **Sync now**.

**Add the files**

1. Open the project's page and add files.
2. Choose **GitHub**.
3. Pick a repository, a branch, and the files you want.

Claude Desktop copies the text files in your selection to your computer.

**Keep them current**

A new commit on the branch does not reach your copies by itself. Choose **Sync now** whenever you want the newest version. Edits are not overwritten: a copy that you or Claude changed remains in the project as a file of its own, and **Sync now** places the repository's version next to it.

**Keep your access**

The copies depend on your access to the repository. They are removed if you disconnect GitHub, if your organization turns it off, or if your GitHub account can no longer open the repository. The removal happens the next time you open the project's page or Claude starts work in the project. When Claude can open the repository with your account again, the copies return. Two situations remove nothing: Claude Desktop being unable to reach GitHub, and its GitHub sign-in having ended.